**I'm new to administering Claude Desktop on 3P. What does "Server-side Auto mode checks" do, and is it still the switch that controls what our provider sees in Auto mode?**

That label belongs to the boolean key `inferenceGatewayAutoModeServerChecks`, available since version 4.16336.0 among the gateway settings. When it is on, the app sends session details so that your inference provider checks risky actions.

It is no longer the setting to rely on for Auto mode. The key is deprecated for Auto mode in favor of **Allow Auto mode**, and its off position will cover only shell commands outside Auto mode. To keep session details from your provider in Code, turn **Allow Auto mode** off.